**Q: Launch includes AI. What does claude-for-legal's launch-review run next?**

It hands off to AI governance, starting with triage. The launch-review skill in the product-legal plugin of Anthropic's claude-for-legal repository is a step-by-step legal review of a product launch. If an AI component was detected in Step 2 of that review, the skill tells Claude to run:

```
/ai-governance-legal:use-case-triage [feature]
```

What follows depends on the triage result. When it comes back CONDITIONAL, Claude is instructed to run a second command for the same feature:

```
/ai-governance-legal:aia-generation [feature]
```

Two conditions therefore apply in sequence: detection of an AI component in Step 2 leads to the triage, and a CONDITIONAL result leads to `aia-generation`.